**Comparing the ownership and audience types in the Claude API's Plugins resource**

List Plugins, `GET /v1/organizations/plugins`, returns the Plugins created under an organization, newest first. Its results span the organization's own plugin marketplaces and members' personal plugin marketplaces. The type definitions of the Claude API's organization Plugins resource draw a similar line between organization and user. Some types are sets of string values, and others are unions, meaning one of several object types.

| Type | Kind | Alternatives |
|---|---|---|
| `PluginOwnerType` | string values | `"organization"`, `"user"` |
| `PluginOwner` | union | `PluginOwnerOrganization`, `PluginOwnerUser` |
| `PluginActor` | union | `PluginUserActor`, `PluginAPIActor` |
| `PluginInstallationPreference` | string values | `"auto_install"`, `"available"`, `"not_available"`, `"required"` |
| `PluginInstallationTarget` | union | `PluginTargetOrganization`, `PluginTargetRBACGroup` |
| `PluginShareTarget` | union | `PluginTargetOrganization`, `PluginTargetRBACGroup`, `PluginTargetOrganizationMember` |
| `PluginReach` | string values | `"contained"`, `"privileged"`, `"remote"` |

`PluginOwner` and `PluginActor` each have two alternatives, but they divide differently. An owner is an organization or a user, while an actor is a user actor or an API actor.

The two target types overlap. Both `PluginInstallationTarget` and `PluginShareTarget` accept the organization and an RBAC (role-based access control) Group. Only `PluginShareTarget` adds a third alternative, `PluginTargetOrganizationMember`.

Among the string-valued types, the counts run from two to four: `PluginOwnerType` has two values, `PluginReach` has three, and `PluginInstallationPreference` has four.